**Q: Writing a thin wrapper class around Anthropic's file storage for Claude. Which operations should it cover?**

The Files API gives you four groups of operations to account for:

- **Upload:** send a file to Anthropic's storage and get back a unique `file_id`.
- **Reference:** put that `file_id` in a Messages request so that the content isn't uploaded again.
- **Download:** fetch files that skills or the code execution tool created.
- **Manage:** list your files, retrieve a file's record, and delete files.

Give the download method some care. It applies only to files produced by skills or the code execution tool, so it won't work on files that you uploaded yourself. Those have `downloadable` set to `false` in their file object, which your wrapper can check first.